**`.claude-plugin/plugin.json`**

`.claude-plugin/plugin.json` is the manifest file of a Claude Code plugin. It sits in a `.claude-plugin/` folder inside the plugin's root directory, and a plugin typically has one. The manifest is optional, however. If it is omitted, Claude Code auto-discovers the plugin's components from the directory layout. When a manifest is included, it needs valid JSON syntax, which is one of the things to check if the plugin doesn't load in a Claude Agent SDK session.

```text
my-plugin/
└── .claude-plugin/
    └── plugin.json
```